**Three needs that call for sample pairs**

You might need Claude to return a specific JSON structure or some other complex format. Edge scenarios, such as sarcastic tweets in a sentiment task, might have to be covered. Or the goal may be to show Claude precisely what a "good" response looks like. All three needs point to the same technique: adding examples, in the form of sample input/output pairs, to the prompt.